**Can someone give me the short inventory of the EFS bucket policy? How many statements, and which are denies?**

The policy on a customer-held Amazon S3 bucket for Enterprise Frontier Safeguards (EFS) holds five statements, of which four deny and one allows.

- `NobodyHardDeletesSlabVersions` (deny) stops `s3:DeleteObjectVersion` under `slab/` and `safeguards-data/slab/`.
- `OnlyThisStacksAnthropicRoles` (deny) refuses `anthropic-efs-*` roles that do not fit this stack's name pattern in this account.
- `NoAnthropicRoleUnderAPath` (deny) refuses `anthropic-efs-*` roles under a path.
- `RequireTls` (deny) refuses every request to the bucket or its objects when `aws:SecureTransport` is `"false"`.
- `S3DeliversInventoryReports` (allow) lets S3 write inventory reports.

`RequireTls` uses `Principal: "*"` and `Action: "s3:*"`, so it covers your own callers as well as Anthropic's. Do not edit this policy after deploying the CloudFormation stack.